# Cloud-side settings that block verification

Linking a cloud account in Anthropic's Verification Portal for Claude Platform involves granting Anthropic access inside the cloud, which the portal then verifies. On each of the three clouds, a setting can get in the way, and a different person has to correct it.

**Google Cloud.** The obstacle shows up in the output of a setup command, as “do not belong to a permitted customer” or “not in permitted organization”. Behind it is a domain-restricted sharing policy, which permits IAM grants only to members of the organization. The command names Anthropic's verifier service account, and the Google Cloud organization admins need to let the project grant that account a role. Some policies can allow only whole organizations, and in that case the Anthropic account team supplies the ID to allow. A policy change can need up to 15 minutes to take effect. The last step is to rerun the command.

**AWS.** Here the symptom is the portal message “Couldn’t verify access”. When none of the causes that the portal lists explains it, the suspect is a resource control policy that prevents principals outside the AWS organization from assuming roles. The AWS admins are the people to ask whether such a policy applies.

**Microsoft Azure.** The same portal message can appear even though Anthropic's app holds the Reader role, if someone granted that role by another route, for example through the Azure portal. The repair has two parts in a fixed order. First, the existing role assignment is deleted. Second, an owner of the subscription runs the second of the Verification Portal's two commands again.